Midway through restoring a self-hosted Claude Managed Agents database on Docker Compose, only the server's service is running (plus `lb`, the load balancer, for stacks using `docker-compose.scale.yml`), so restored records can be corrected. Once they are, and once any `/workspace` files you want from sessions newer than the backup are copied, the sandboxes can come up. Those uncopied files are gone permanently afterward. Start your stopped workers, switch to the first terminal rather than the client-configured second one, and run:

```bash
docker compose up --build -d
```